**I installed Claude Code a while ago and `claude` was never on my PATH. I assumed updating would eventually sort it out. Will it?**

It won't. If you installed Claude Code before v2.1.361, the installer left your PATH (the directories your shell searches for programs) unchanged, and updates don't change it either.

What does work is running the install command again, which has the installer add Claude Code to your PATH. The exception is the group of setups where you add Claude Code to PATH yourself. In those, you make the change by hand.

Choose the command carefully when reinstalling. If you want to stay on your current channel or version, use the install command that installs that channel or version.